A startup founder fills in an investor template whose team slide shows four people, while her company has three. She also has a list of milestones to add.

The pptx skill in Anthropic's anthropics/skills repository gives rules for editing the slide XML. For the empty slot, delete the fourth member's entire group, image plus text boxes, not just its text, then check for orphaned visuals.

For the milestones, use one `<a:p>` per list item and copy the sibling's `<a:pPr>` to preserve spacing. Titles, section headers and inline labels such as `Status:` or `Owner:` get `b="1"` on their `<a:rPr>`. Bullets inherit from the layout; override them only with `<a:buChar>`, `<a:buAutoNum>` (numbered) or `<a:buNone>`, and never type a literal `•`. Any text with leading or trailing spaces needs `xml:space="preserve"` on its `<a:t>`.